People who would benefit most from having patterns detected in their chronic illness symptoms are often the ones least likely to generate the necessary data. Two habits explain this: most won't maintain a manual log, although identifying what causes a flare-up calls for tracking everything, and many hold things back from the professionals treating them. This is the gap described in the Claude customer case study on Juno, the AI health assistant built to address it.